The S&P Global earnings-preview-single skill numbers all figures in its earnings preview sequentially and gives each a title and source line. The first four are:

- Figure 1, Quarterly Revenue & Diluted EPS: a bar/line combo over 8 quarters.
- Figure 2, Margin Trends (Gross & Operating %): a dual line chart over 8 quarters.
- Figure 3, Revenue Growth y/y %: bars with green/red conditional coloring.
- Figure 4, Business Segment Revenue: a table with columns Segment, Latest Q Rev ($M), % of Total and y/y Change.